# Design note: an overnight UI test runner on Claude computer use

**Goal.** Run regression checks on a desktop application with Claude Sonnet 5 and the computer use toolset, `computer_toolset_20260801`, which lets the model take screenshots and request clicks and keystrokes.

**Why overnight.** Latency in computer use might be too high next to a human at the keyboard. Automated software testing in a trusted environment is the kind of job where that doesn't matter.

**Where the data lives.** Computer use is a client-side tool, meaning our runner executes every action. Screenshots, mouse actions, keyboard input, and session files are captured and stored in our environment, and Anthropic doesn't store them. Anthropic processes the screenshot images and action requests in real time during each API call, and its API and data retention policy governs those requests. The tool is eligible for zero data retention (ZDR), with restrictions for Covered Models.

**Diagnostics.** Claude Sonnet 5 might err or hallucinate when it produces coordinates. We set `display: "summarized"` on the thinking configuration to see its reasoning, because models that support the toolset leave thinking text out by default.

**Review.** An engineer verifies the action logs each morning. Jailbreaks and prompt injection remain possible, including instructions hidden in a webpage or image. Anything that requires perfect precision or sensitive user information gets human oversight.

**Cost.** Standard tool use pricing applies. The toolset's default declaration adds about 4,590 input tokens per request on Claude Sonnet 5, against about 4,520 on other supported models. Disabling `zoom` through `configs` would remove about 410. Screenshot and zoom images count as image input, tool results add tokens, and a bash or text editor tool would bring its own cost. We estimate with the token counting endpoint and record exact counts from `usage`.